**Code review: mount command for a code-analysis agent**

The change under review launches an Agent SDK agent in Docker to analyze a repository without editing it:

```bash
docker run -v /path/to/code:/workspace:ro agent-image
```

**Approved: the `:ro` flag.** A read-only mount is the right choice when the agent analyzes code and has no need to modify it.

**Change requested: read-only doesn't mean secret-free.** The agent can still read everything in the mounted directory, and that alone can expose credentials. Please exclude or sanitize these project files before mounting:

- `.env` and `.env.local` hold API keys, database passwords and other secrets.
- `.npmrc` and `.pypirc` hold package registry tokens.
- `*-service-account.json` files are GCP service account keys.
- `*.pem` and `*.key` files are private keys.

**Change requested: check for home-directory credentials.** If the mounted path takes in any of the following, they need the same treatment:

- `~/.git-credentials` stores Git passwords or tokens in plaintext.
- `~/.aws/credentials` stores AWS access keys.
- `~/.config/gcloud/application_default_credentials.json` stores Google Cloud ADC tokens.
- `~/.azure/` stores Azure CLI credentials.
- `~/.docker/config.json` stores Docker registry auth tokens.
- `~/.kube/config` stores Kubernetes cluster credentials.

**Suggestion.** Instead of mounting the directory as it stands, consider copying only the source files that the analysis needs, or applying `.dockerignore`-style filtering first. The same review points hold when the container runs Claude Code.